Prompt caching reads do not cost the same share of the base input price on every Claude model. On Claude Fable 5 a read costs 10% of that price, on Claude Fable 5.2 it costs 2.5%, and on Claude Opus 5.6 it costs 5%. Batch API requests, meanwhile, are 50% off. A developer comparing such rates across models can consult the full price list, batch discounts and prompt caching rates included, on the Claude Platform Pricing page: https://platform.claude.com/docs/en/about-claude/pricing.